**`Unable to list tools from server` and `[... failed: ...]`**

These two messages come from the Rust client in the Model Context Protocol (MCP) "Build an MCP client" tutorial. `Unable to list tools from server` calls for verifying that the server starts successfully and communicates over stdio. `[... failed: ...]` in the output means the server rejected a tool call. The client also passes that message to Claude as a failed `tool_result`, which leaves room for Claude to retry with different arguments.